Maintainer status is not needed to suggest that a Model Context Protocol feature be deprecated, kept Deprecated for longer, or brought back to Active. Any contributor can write such a proposal under MCP's SEP process. The sponsor of the proposal, however, has to be a Maintainer or Core Maintainer. Both roles are set out in SEP-2596 (created 2026-04-17), the Specification Feature Lifecycle and Deprecation Policy.